**After matching IDs to names, one project shows up twice in my report. I thought each project had exactly one ID?**

An upgraded project is an exception. When a project has been upgraded to the new projects experience, Usage and Cost Analytics API reports by project can list it under two IDs, which gives it two rows. To get that project's full cost, add both rows together.

Name lookups in the Claude Enterprise Analytics API depend on each ID's prefix: Get Chat Project Usage handles `claude_proj_` IDs, and Get Project Usage handles `chan_` IDs, the form used for the new projects experience. Code that charges back by project should allow for two IDs per project. Grouping by project is in beta, for Claude Enterprise organizations with access to project tags.